# Four classes of request fields in fallback credit redemption

When a Claude model refuses a request under the fallback credit beta, the refusal may include a token that a retry on a fallback model redeems. The API checks the retry against the refused request, and the request fields fall into four classes.

**Fixed fields.** Ten fields must match: `system`, `messages`, `tools`, `tool_choice`, `thinking`, `cache_control`, `output_config`, `mcp_servers`, `context_management` and `container`. Narrow exceptions exist for `thinking`, `output_config.effort` and `output_config.task_budget`. The comparison runs on the parsed requests, so a different key order or different JSON whitespace is harmless. Since the conversation is fixed, `thinking`, `redacted_thinking` and `connector_text` blocks from earlier turns stay in it. The API handles those blocks, and the client should not remove them on the fallback model's behalf.

**Free fields.** The retry may set `model`, `max_tokens`, `stop_sequences`, `stream`, `metadata` and `service_tier` differently. A streamed request can therefore be retried without streaming, or with a larger `max_tokens`.

**The one-way field.** `speed: "fast"` can be removed but never added. A refused request without it cannot gain it on the retry, and a request that had it may keep it only where the fallback model has fast mode.

**The forbidden field.** `fallbacks` has to be removed from the retry.

Two terms need careful reading in the related rules about retry forms, which cover whether a retry resends the unchanged request or continues the partial response. There, `output_format` also stands for `output_config.format`, so a rule that names the first applies to both. A "forced" `tool_choice` is one whose type is `any` or `tool`.